# Worked Example: Applying the /explore-data Rules to an Orders Table

Suppose a hypothetical orders table of 10,000 rows is profiled with `/explore-data`, the dataset-profiling skill in the data plugin of Anthropic's knowledge-work-plugins repository. For each column the skill calls for the null count and null rate, the distinct count and cardinality ratio (distinct / total), the 5-10 most frequent values with frequencies, and the 5 rarest values as a check for anomalies.

**`region`** has 800 nulls, a rate of 8%. The skill warns above 5% nulls and alerts above 20%, so this column earns a warning. Its 6 distinct values fall within the 3-50 range that the skill treats as reasonable cardinality for a categorical column, making it a candidate dimension for slicing.

**`notes`** has 2,500 nulls, or 25%, which crosses the alert threshold.

**`user_id`** has 50 distinct values, a ratio of 0.005. A "user_id" with only 50 distinct values is the skill's own example of a low-cardinality surprise; the reverse problem is a categorical column with too many distinct values.

**`revenue`** includes negative amounts and the value "999999". Negatives where only positives are expected count as suspicious, as do placeholders such as "N/A", "TBD", "test" and "999999", and future dates in historical data. An extremely skewed distribution would also be flagged, because it could affect averages.

The remaining flags cover duplicates in a natural key and encoding issues: mixed case in categorical fields, trailing whitespace and inconsistent formats.

Alongside dimensions, the skill's recommendations cover key metric columns (numeric, with meaningful distributions), time columns suited to trend analysis, natural groupings or hierarchies, and potential join keys to other tables.